The oss-review skill in the ip-legal plugin of Anthropic's claude-for-legal repository tells Claude to offer a dashboard in two situations: when the scan surfaced more than about 10 packages, or any time the user asks. The offer is shaped to license review. It covers counts by license family (permissive, weak copyleft, strong copyleft, AGPL, proprietary, unknown), the risk distribution, and a table of findings with severity and package version.